The header `agent-memory-2026-07-22` unlocks memory store calls in Claude Managed Agents, where memory stores (beta) keep agent memory across sessions. Three platforms require it: the Claude API, Claude Platform on AWS, and Claude Models on Google Cloud (Anthropic managed). Amazon Bedrock is not among them, so don't send `agent-memory-2026-07-22` there. Bedrock memory store requests carry `managed-agents-2026-04-01` instead.